**Questions developers ask before reselling Claude with zero data retention**

*Our product runs on Claude Platform. Can we give zero data retention (ZDR) to every customer we have?*

Not automatically. Your customers, called "end customers" in this program, have to be checked for eligibility before you offer them ZDR. An end customer qualifies only when two things hold together: it has a direct agreement with you, and it meets Anthropic's eligibility criteria.

*What counts as meeting the criteria?*

There are two routes. The company can appear on Anthropic's eligibility list, or it can satisfy criteria that Anthropic has approved for you in writing. Either route still depends on the direct agreement with you. Don't start serving anyone outside those two groups with ZDR.

*A company is on the eligibility list but has no agreement with us. Does the listing alone qualify it?*

No. A listed company without a direct agreement with your platform isn't eligible.

*Does the check cover every Claude model?*

It applies to certain models only. Confirm whether the models you serve are among them before you plan the work.

*What happens to end customers who fail the check?*

On the models that the check covers, you must use standard data retention for them.

*Anthropic told us that our end customers apply to it directly. Do we still run the check ourselves?*

No. In that case you follow the separate process called "Let end customers apply for zero data retention." Platforms on that path don't receive the eligibility list, so a 404 error from the list request is the expected result for them.